**Do you need to log in to use the FeatPaper plugin? A decision guide**

The answer depends on which task you want done. According to its listing in the Claude marketplace, the FeatPaper plugin turns out documents and reports as desktop and mobile PDFs and can register them on FeatPaper. The listing names three activities and gives a login rule for each.

| What you want to do | Login required? |
|---|---|
| Create a document | No |
| Download a file | No |
| Register an upload on FeatPaper | Yes |

Two cases show how the rule applies.

Suppose you want a report as a desktop PDF and a mobile PDF, and you only intend to download the files. Both steps, creating and downloading, work without login, so you can finish the job without one.

Now suppose you want that same report registered on FeatPaper. Creating it still needs no login, but the registration step does, so you must log in before the upload can be registered.

If the plugin's origin matters to your choice, the marketplace entry supplies two details. The maker is FeatPaper, which shares its name with the plugin, and the entry is marked "Anthropic verified".